# The `summarize-channel` Command in the Slack Plugin

Anthropic's GitHub repository anthropics/knowledge-work-plugins contains a partner-built Slack plugin. According to its README, the plugin holds the configuration needed to integrate Slack with Cursor IDE and Claude Code, so that an agent can work with a Slack workspace through natural language. One of its commands, `summarize-channel`, is defined in `partner-built/slack/commands/summarize-channel.md`, whose front matter reads:

```
---
description: Summarize recent activity in a Slack channel
---
```

The command's input is a channel name, supplied as `$ARGUMENTS`. Any leading `#` is stripped from that name.

The instructions fall into a gathering phase and a writing phase. Gathering relies on three Slack tools called in order. Claude calls `slack_search_channels` to obtain the channel's ID, then `slack_read_channel` to read recent messages, and then `slack_read_thread` to read the contents of threads that have replies.

In the writing phase, Claude is told to produce a concise summary organized by topic or theme. Four kinds of content belong in it: an overview of the main topics discussed, the key decisions or action items mentioned, notable announcements or updates, and active threads along with their conclusions, if they have any.

The command also governs presentation. It asks for a scannable result made of short bullet points grouped by topic. Claude is to mention who said what when that is relevant, and the command gives decisions and action items as examples of such cases.